**`allowManagedModsOnly`**

`allowManagedModsOnly` is an option on Claude Code's built-in guard, a policy mod that loads ahead of every mod a user installs. (A mod is a plugin that runs code inside Claude Code.) Left unset, the option lets users' own mods run. Set to `true` in managed settings, it allows only the organization's mods and the mods built into Claude Code to run their hooks. Claude Code refuses every other mod, including one that a user installed or named with `--plugin-dir`.

```json
{
  "pluginConfigs": {
    "cc-plugin-sec-default@builtin": {
      "options": { "allowManagedModsOnly": true }
    }
  }
}
```